**Finding which message changed after a thinking-signature error**

When a conversation edit invalidates a thinking block on a model such as Claude Opus 5.6, the Claude API's error text may point to the cause: an optional sentence identifies the first message that changed. Because it is optional, some responses won't carry it. A different added sentence shows up if the request lacked the beta header for the suggested `drop_block` setting, and it names that header (the beta is `thinking-binding-controls-2026-08-01`). Both additions belong to the history-editing check's 400, recognizable by the words "The block is bound to a different conversation."